To count or scan all Claude models, a Python developer might reach for `.data` on the result of the list call, and that is the form to avoid. The Claude Models API result should be iterated as it comes, because the page object from `client.models.list()` fetches further pages by itself during the loop. TypeScript users get the same auto-pagination on iteration from the Anthropic TypeScript SDK. With `client` as an Anthropic Python SDK client:

```python
names = [m.display_name for m in client.models.list()]
print(len(names))
```